Ricardo ran the provisioning script for the first time and found no service or load balancer in his AWS account afterward. The script was `setup.sh` from the Claude apps gateway bundle at `examples/gateway/aws` in `anthropics/claude-code`, a working example rather than a supported production deployment.

Two inputs must exist before the first deploy: the Okta OIDC client secret (the identity provider credential) stored in AWS Secrets Manager, and the ACM certificate for HTTPS. If either is missing, the script skips the ECS and Application Load Balancer deploy, names the missing inputs, and prints the `create-secret` command. Ricardo reads that output, creates both, and re-runs `setup.sh`. When the script finishes, it prints the manual steps that remain.